"Security, privacy, and controls need to be built into the architecture from the beginning." The reasoning behind that statement is that more capable AI models raise the standard that the system surrounding them must meet. It was the answer Salesforce's Meir Amiel gave when Anthropic asked him, in an interview dated December 18, 2026, how more capable models change what he needs from the systems around them. Amiel serves as Salesforce's President and Chief Trust and Infrastructure Officer.